"Prompt evaluation" is the second section of "Building with the Claude API", a course on Claude Academy. Its six lessons are Prompt evaluation, A typical eval workflow, Generating test datasets, Running the eval, Model based grading, and Code based grading. "Eval" in these titles is short for evaluation. The section finishes with a quiz on prompt evaluation.